# Reply to a colleague: "Which headers does my shell script need?"

You asked why your script reaches Claude Managed Agents sessions but fails with a 400 on memory stores, and whether you should have used Bearer authentication. I'll take the second question first.

Either form of the API key is accepted. You can send `x-api-key: <key>` or `Authorization: Bearer <key>`. If you saw Bearer in a request made by an SDK, that is because the SDK releases that send `anthropic-version: 2026-10-21` choose it. Your script does not have to follow them.

For an agents or sessions request, three things are mandatory: the key, a version header and the beta header, since Managed Agents is in beta.

```
x-api-key: <key>
anthropic-version: 2026-10-21
anthropic-beta: managed-agents-2026-04-01
```

The date `2026-10-21` is one example of a version value.

Now the 400. You told me that for memory stores you kept the Managed Agents beta value and added `agent-memory-2026-07-22` next to it. A memory store request that carries both values is rejected with a 400. The memory value is a replacement:

```
x-api-key: <key>
anthropic-version: 2026-10-21
anthropic-beta: agent-memory-2026-07-22
```

So let the script pick the value per API. Agents, environments, sessions, vaults, deployments and deployment runs get `managed-agents-2026-04-01`. Memory stores get `agent-memory-2026-07-22` alone. Your calls to the Files and Skills APIs need no beta header, because those two APIs have left beta.

Should you later rewrite the script with an SDK, this selection disappears from your code. The SDK sets the memory value on `client.beta.memory_stores.*` calls and the Managed Agents value on calls to the six resource groups listed above.